Recovering from a response that missed its schema takes two steps with the tool runner, the beta Claude SDK helper that automates tool calls. Detection comes first: read the stop reason on the last message the runner produced. The retry comes second: create a fresh runner and omit the turn that failed. The value that can signal the mismatch on models later than Claude 5.5 is `schema_enforcement_failed`.